Claude Models on Google Cloud (Anthropic managed) is the Claude API, run by Anthropic and reached through a Google Cloud project. Its context window sizes match those of the Claude API. A developer who knows a given model's context window limit on the Claude API can use that same figure when calling the model through this Google Cloud offering.